Priya runs a small catering business and wants a fresh place for everything about her autumn menu, with recipes attached and a few rules for Claude to follow. She doesn't know where to click.

She needs a classic project in Claude Cowork, a workspace that groups related tasks. To create one, she finds Projects in the left navigation panel. If she has the new look and doesn't see it there, she opens her library and selects the "Projects" tab. She then clicks the "+" button, or "New" if that appears.

Three ways to create the project are offered: "Start from scratch", "Import from project", and "Use an existing folder". Priya has nothing set up yet, so she chooses "Start from scratch", which lets her set up a new folder with instructions and files.